Mac users who run Anthropic's desktop Claude app have a feature with its own dedicated how-to article: quick entry. The product it belongs to is Claude Desktop, and the platform named for it is Mac. Anyone looking for instructions can find them in the Claude Help Center under the title "Use quick entry with Claude Desktop on Mac."